**How many parallel workers is too many?**

Priya leads a logistics startup's backend group and wants a dozen copies of Claude working on a release at once, assuming twelve will finish twelve times faster. The Claude Code feature for this is agent teams, where one lead session coordinates teammates that each work in their own context window. It is experimental and disabled by default; set `CLAUDE_CODE_EXPERIMENTAL_AGENT_TEAMS=1` in settings.json or the environment to enable it.

Claude Code sets no hard limit on teammate count, so twelve is allowed. Three practical constraints argue against it. Token costs scale linearly, because every teammate consumes tokens independently. Coordination overhead grows with each addition: more communication, more task coordination and more potential for conflicts. Returns also diminish, since beyond a certain point extra teammates don't speed up the work proportionally. Priya would pay for twelve context windows without getting twelve times the speed.